**Q: If I set `max_items = 0` on `anthropic_rbac_role_permissions`, I get an empty list back, right?**

No, you get everything. In the Anthropic Terraform provider (public beta), the `anthropic_rbac_role_permissions` data source lists the permissions of one RBAC Role, and `max_items` is an optional number that sets the maximum number of items to fetch. When it is 0, or when it is left unset, all items are fetched. To cap the result, give it a limit, as in this block that fetches at most 10 items:

```hcl
data "anthropic_rbac_role_permissions" "example" {
  rbac_role_id = "<ID of the RBAC Role>"
  max_items    = 10
}
```

Removing the `max_items` line returns the role's full list of permissions.